The `--label` option of `claude auto-mode defaults` narrows the output of Claude Code's built-in auto mode classifier rules so that you can read one rule's full wording without piping through `jq`. Give it the start of the rule's label. The match is a case-insensitive prefix on each label, and any section with no matching rule is printed as an empty list.

```bash
claude auto-mode defaults --label 'Git Destructive'
```